**Can `count_tokens` take a `thinking` setting, or is that only for real message calls?**

It takes one. In the Python SDK, `client.messages.count_tokens` accepts `thinking`, and an earlier assistant turn can be a content list holding a `thinking` block (fields `thinking` and `signature`) and a `text` block. This example uses Claude Opus 5.6, with the signature shortened:

```python
import anthropic

client = anthropic.Anthropic()

response = client.messages.count_tokens(
    model="claude-opus-5-6",
    thinking={"type": "adaptive"},
    messages=[
        {
            "role": "user",
            "content": "Are there an infinite number of prime numbers such that n mod 4 == 3?",
        },
        {
            "role": "assistant",
            "content": [
                {
                    "type": "thinking",
                    "thinking": "This is a nice number theory question. Let's think about it step by step...",
                    "signature": "EuYBCkQYAiJAgCs1le6/Pol5Z4/JMomVOouGrWdhYNsH3ukzUECbB6iWrSQtsQuRHJID6lWV...",
                },
                {
                    "type": "text",
                    "text": "Yes, there are infinitely many prime numbers p such that p mod 4 = 3...",
                },
            ],
        },
        {"role": "user", "content": "Can you write a formal proof?"},
    ],
)

print(response.json())
```

The output looks like `{ "input_tokens": 88 }`. Whether that earlier thinking block is included depends on the model: it counts on models that keep all prior turns and is stripped on models that keep only the last turn.